**Can I just pick our Cloud Storage bucket on an existing workspace? We use Claude Models on Google Cloud (Anthropic managed) and have Legacy Zero Data Retention.**

In the Claude Console, use a new workspace instead. An organization on Claude Models on Google Cloud (Anthropic managed) with a Legacy Zero Data Retention (ZDR) arrangement selects the **Enterprise Frontier Safeguards** card and its bucket while creating that workspace.

Talk to your Anthropic account team before you do so. On this platform, with Legacy ZDR, Sealed Safety Data might go to Anthropic-managed storage at first, ahead of your own bucket. That warning covers both selecting the bucket in the Console and attaching it through the Admin API. Enterprise Frontier Safeguards (EFS) is in beta.